**How does the Zoom plugin's RTMS bot tell Zoom which meeting data it wants, and what can it ask for?**

It sends a single subscribe message over the media WebSocket. In the Zoom plugin's RTMS (Real-Time Media Streams) bot example, the function `subscribeToStreams` asks for all five available streams: audio, video, transcription, share (screen share) and chat. The message is JSON with `type: 'subscribe'` and a `streams` array:

```javascript
function subscribeToStreams(mediaWs) {
    // Subscribe to all available streams
    mediaWs.send(JSON.stringify({
        type: 'subscribe',
        streams: ['audio', 'video', 'transcription', 'share', 'chat']
    }));

    console.log('[MEDIA] Subscribed to: audio, video, transcription, share, chat');
}
```

The `mediaWs` argument is the media socket, so this message does not travel over the signaling connection.